**Saving a credit renewal workflow as a skill in Claude**

A skill lets Claude repeat a credit renewal workflow on later deals. After the process has worked for one borrower, the user can ask Claude to save it as a skill, and the next renewal in the portfolio then follows the same steps. Renewal underwriting suits this because it runs the same loop every cycle: a policy check with Claude, spread updates in Claude for Excel, and a memo draft in Claude for Word.